**A Slack thread where Claude Tag keeps refusing to continue**

Priya, an events coordinator, has spent weeks planning a conference with Claude in one Slack thread. Today Claude Tag, the Claude app she mentions as `@Claude` in Slack, answers her with this:

> This conversation is too long for me to process and I couldn't finish this turn — please start a new thread to continue.

She waits an hour, mentions `@Claude` again, then tries a shorter request. None of these attempts can work. The message means the thread has grown past what one session can hold, and a thread in that state stays too long forever. Waiting doesn't clear it, and retrying in the same thread won't succeed however many times she asks. Priya should do what the message says and continue the planning in a new thread.